**Why does a geometry estimate in claude-for-manufacturing record which bodies were in the CAD file? It seems like an odd thing to ship along with a part description.**

It guards against a fault in the Fusion connector. The connector can replay an earlier script into every later call until Fusion restarts, and that puts geometry nobody asked for into the document. The geometry estimate contract of the claude-for-manufacturing plugin (GitHub repository anthropics/claude-plugins-official) handles this with a required object called `document_integrity`. Bodies and sketches are listed before and after every design step, and the result travels with the estimate when `rfq-to-quote` hands it to `quote-build`, the skill that derives hours from it.